**Q: Quick way to scan for vulnerabilities before I commit?**

In Claude Code, run this command from your terminal:

```
/security-review
```

Anthropic's guide "Scaling agentic coding across your organization" describes it as a way to run ad-hoc security analyses before committing code. The command uses a specialized security-focused prompt that checks for common vulnerability patterns, including SQL injection risks, cross-site scripting (XSS) vulnerabilities, authentication and authorization flaws, insecure data handling, and dependency vulnerabilities. The same guide recommends using Claude Code alongside your team's existing security tools rather than as a replacement for them.